Three needs point to three different Claude features. Searching your Drive, Gmail, and Calendar while chatting at claude.ai calls for the Google Workspace connectors. Working across web pages in the browser is the job of Claude in Chrome. Having Claude sit within one particular Google Doc, Sheet, or Slides deck and make edits to it requires Claude for Google Workspace, a beta extension on Pro, Max, Ultra, Team, and Enterprise plans.